Claude Opus 5.6 and Claude Sonnet 5.6 are off by default on Enterprise plans, according to Anthropic's changelog entry announcing them. An owner can turn them on by going to Organization settings > Models. The same announcement added that Enterprise access and defaults would update on January 5 based on current settings, unless an owner opted out first.